**Field guide: five things Claude Platform sends back, and what to do with each**

**`diagnostics` (Messages API response field).** Responses from `POST /v1/messages` began always including this cache diagnostics field on September 23, 2026. It is `null` when the request had no `diagnostics` object. From September 18, 2026 that rule had covered requests sending the `cache-diagnosis-2026-04-07` header, which earlier got no field in that case. Handle `null`.

**`compaction` (signed block).** Added on September 14, 2026 on the Claude API, in beta with `compact-2026-09-04`. A request with the top-level `compaction` parameter returns this summary of the messages you sent. Store it, then send it first in later requests as the replacement for those messages.

**`mcp_tool_listing` (block).** Added on September 22, 2026, in beta on the Claude API. With the `inline-tools-2026-09-15` and `mcp-client-2026-09-15` headers together, a `tool_addition` block in a mid-conversation system message can define an MCP toolset, and this block records each server's fetched tool list. Send it back to pin the list.

**`thinking_mismatch_allowed` (entry in `input_transformations`).** This second entry type arrived on September 14, 2026 under the `thinking-binding-controls-2026-08-01` beta header. It identifies a thinking block that failed the prefix check but still reached the model unchanged, because the check wasn't enforced on that request. Log it to locate edits to `system`, `tools` or earlier messages before enforcing with `prefix_mismatch_behavior`.

**`evaluation` (Claude Managed Agents event field).** The `auto` permission policy, added on September 10, 2026, has the server evaluate every agent or MCP tool call and then run it, deny it or pause for approval. Read `evaluation`, next to `evaluated_permission`, on `agent.tool_use` and `agent.mcp_tool_use` events to see how a call was evaluated.